Chasing an intermittent failure, Leila inherited a Python script that points the Claude Code CLI's error output at a log file. The file stays empty on every run. The script sets `debug_stderr` to an open file handle.

That field of `ClaudeAgentOptions` is deprecated, and the Python Agent SDK ignores its value. The way to receive the CLI's stderr output is the `stderr` option, a callback of type `Callable[[str], None] | None` that defaults to `None`. Leila writes a function that takes a string and forwards it to her logger:

```python
import logging
from claude_agent_sdk import ClaudeAgentOptions

logging.basicConfig(filename="cli-stderr.log", level=logging.INFO)


def log_stderr(text: str) -> None:
    logging.info(text)


options = ClaudeAgentOptions(stderr=log_stderr)
```

She removes the `debug_stderr` argument, since it has no effect, and passes `options` to `query()` or `ClaudeSDKClient`.